A two-person wedding photography studio has two wishes. Hana wants a web application that clients can reach at the studio's own address. Her partner wants something with no visible page at all, a background process tying together the team chat, the email inbox, and their planning notes. They ask whether a single tool covers both.

The Claude marketplace listing for the CodeWords plugin says that it builds both kinds of thing. The first is full-stack web apps deployed to the user's own URL, which fits Hana's request. The second is backend automations that connect to Slack, Gmail, Notion, and, in the listing's words, "hundreds of other services." Since the studio uses Slack for chat, Gmail for email, and Notion for notes, all three are among the services the listing names. In either case, per the listing, the user describes what to build in conversation and CodeWords handles the code and deployment.